# How to set up a Spring AI MCP server project in Java

These steps prepare the project for a STDIO-based Model Context Protocol (MCP) weather server written in Java with Spring AI's MCP boot starter.

1. Confirm that Java 17 or a later release is installed, and plan on Spring Boot 4.1.x or newer.

2. Bootstrap the project with the Spring Initializer, found at https://start.spring.io/.

3. Add two dependencies, the Spring AI MCP server starter and Spring Web. Maven identifies each by groupId and artifactId:

```xml
<dependencies>
      <dependency>
          <groupId>org.springframework.ai</groupId>
          <artifactId>spring-ai-starter-mcp-server</artifactId>
      </dependency>

      <dependency>
          <groupId>org.springframework</groupId>
          <artifactId>spring-web</artifactId>
      </dependency>
</dependencies>
```

4. Set two application properties: switch the banner off and leave the console logging pattern empty. In `application.properties` they read as follows, with nothing after the second equals sign:

```properties
spring.main.bannerMode=off
logging.pattern.console=
```

A project that uses `application.yml` writes the same settings as `spring.main.banner-mode: off` and a `logging.pattern.console` key with no value. The spelling differs between the two files: `bannerMode` in one and `banner-mode` in the other.

5. Create the entry point, a Spring Boot application class named `McpServerApplication` that carries `@SpringBootApplication`. Its bean takes `WeatherService`, the class holding the server's `@Tool` methods, and turns those methods into callbacks the MCP server can use:

```java
@SpringBootApplication
public class McpServerApplication {

	public static void main(String[] args) {
		SpringApplication.run(McpServerApplication.class, args);
	}

	@Bean
	public ToolCallbackProvider weatherTools(WeatherService weatherService) {
		return  MethodToolCallbackProvider.builder().toolObjects(weatherService).build();
	}
}
```

6. Once `WeatherService` is written, build the server with `./mvnw clean install`.